The Claude apps gateway centralizes policy for Claude Code. Administrators define managed settings once on the server. Clients receive the policy at sign-in, and the gateway then enforces it on every request. Allowed models and default settings can both be adjusted centrally. Policy is one of five functions Anthropic lists for the gateway, alongside identity, telemetry, routing and spend caps.